Users of an agent product expect to page through old conversations, see each one's title, branch and time of last change, reopen its messages, give it a new name or a tag, narrow the list with a filter, and branch off from any point. All of these needs are met by the Claude Agent SDK's session management functions, which work on the conversation transcripts saved on disk. Python developers get them in `claude-agent-sdk` starting with version 0.1.51.